**Advice for authors of synchronous custom tools in a Python worker**

If you define a custom tool with `@beta_tool` and run it in a Python SDK worker for self-hosted Claude Managed Agents (beta, header `managed-agents-2026-04-01`), know how it behaves when an operator stops the session.

The worker has no way to cancel a synchronous tool of this kind. On detecting the stop, it waits for such calls to finish, for at most 150 seconds counted across all of them. Any call still unfinished at that point gets an error result, while the tool code itself keeps running. An error result therefore does not prove that your function has ended.

To observe this, stop a test session from a machine other than the worker host. The work item ID is the positional argument and the environment ID is a keyword:

```python
import os

import anthropic

client = anthropic.Anthropic()

work = client.beta.environments.work.stop(
    os.environ["ANTHROPIC_WORK_ID"],
    environment_id=os.environ["ANTHROPIC_ENVIRONMENT_ID"],
)
print(work.state)
```

Operators may also force the stop. In Python they add `force=True` to this call. The CLI equivalent is `--force`, C# uses `Force = true`, Java and Rust use `.force(true)`, and Go uses `BetaSelfHostedWorkStopRequest: anthropic.BetaSelfHostedWorkStopRequestParam{Force: anthropic.Bool(true)}`.

Forcing offers your tool no shortcut. It turns the work item to `stopped` without waiting for the worker's confirmation, but the worker only learns of the stop on its next heartbeat, and the in-flight call ends no sooner than it would under a graceful stop. A `stopped` state after a forced stop is thus no evidence that the tool has finished.